Traffic to Yuki's team chat bot outgrew one machine, so she added more containers and a load balancer that spreads requests evenly. Follow-up messages now land on containers that are not running the conversation they belong to.

Her bot uses long-running sessions in the Claude Agent SDK, and each session lives in its own subprocess inside one particular container. To scale such sessions across hosts, she keeps the pool of containers behind the load balancer but pins each session to a single container using consistent hashing on `sessionId`. Requests with the same session ID then keep hitting the same container, and so reach the same running subprocess.

The pinning lasts until the session is evicted or the container restarts. Local disk is lost on a restart, so conversations that users expect to resume also need their transcripts mirrored to durable storage with a `SessionStore` adapter.